**Reading and updating a meeting livestream with Zoom's API**

Changing a livestream's status is a separate call from updating the livestream itself, even though both use `PATCH`. The status change goes to `/meetings/{meetingId}/livestream/status`, and the general update goes to `/meetings/{meetingId}/livestream`. Reading the details is a `GET` on that shorter path. In the Zoom Meetings API reference shipped with the Zoom plugin for Claude (anthropics/knowledge-work-plugins), the status call is `meetingLiveStreamStatusUpdate`, the update is `meetingLiveStreamUpdate`, and the read is `getMeetingLiveStreamDetails`.